**Model check versus conversation match**

The model check is distinct from the conversation match in preserved thinking. The conversation match asks whether the system prompt, tools and messages before a `thinking` block are the ones recorded in its `signature`. The model check asks whether the model now handling the Claude API request can read that block at all. It becomes relevant when a conversation changes models partway through. Preserved thinking applies to models including Opus 5.5 and later, Sonnet 5.5 and later, and Claude Haiku 5.5.